A customer-support bot for a furniture retailer starts failing on some requests after the team adds `thread` to its Messages API calls. The retailer's Claude API organization has a zero data retention (ZDR) arrangement, and the failures come back with status `400` and the error `thread_unsupported_request`.

This is expected behavior. Message threads hold conversation contents in memory on Anthropic's side for a short time and are not ZDR eligible. Under both Legacy ZDR and EFS ZDR (beta), the Claude API blocks some `/v1/messages` requests that include `thread` and answers with that error.

To fix the bot, remove `thread` from the request and send the full conversation in the call. A standard Messages API request is eligible for ZDR, so the bot can keep the history on its own side and pass it along each turn.